**The `cad_backend` field**

`cad_backend` is an optional enum in the header of the variant manifest, a handoff format in the claude-for-manufacturing plugin (anthropics/claude-plugins-official). It takes `fusion` or `none`, or null. Today Fusion is the one implementation behind the CAD adapter interface. The variant manifest contract keeps the field even with a single backend, so that a CAD connector appearing later drops in as a new enum value without a redesign.

```yaml
cad_backend: fusion
```